Noor set up a recurring job in Claude that updates a spreadsheet through the Microsoft 365 connector. During one run she clicked an approval quickly, and now the file changes each time with no prompt. She had selected **Allow for all scheduled runs**, which lets later runs of a scheduled task use that tool without asking. To reverse it, she opens the scheduled task, sets it to **Manual**, and removes any approval listed under **Always allowed**. Every scheduled task carries its own approval mode, so anyone who wants to approve Microsoft 365 changes personally selects **Manual** for each task that uses the connector. On Team and Enterprise plans, an Owner or Primary Owner can limit these choices.